Before handing over a booking tool to a consulting firm, freelancer Hana wants a quick check that her code can make a Zoom meeting, look it up and remove it.

The Zoom plugin's testing and development guide, part of the partner-built Claude plugin in Anthropic's knowledge-work-plugins repository, shows that sequence. It runs three calls in order through `testAPICall(name, fn)`, a helper that logs "Testing", awaits the function, logs "Pass" and returns the result, or logs "Fail" and rethrows the error:

```javascript
await testAPICall('Create meeting', () => 
  createMeeting({ topic: 'Test' })
);
await testAPICall('Get meeting', () => 
  getMeeting(meetingId)
);
await testAPICall('Delete meeting', () => 
  deleteMeeting(meetingId)
);
```

`createMeeting` comes first, with the topic 'Test'. `getMeeting(meetingId)` follows, and `deleteMeeting(meetingId)` comes last. Each call is awaited before the next begins, and the log shows Hana by label which step passed or failed.